After eight years at a large firm, a trial lawyer opens her own office. She now handles everything herself, from taking on a new dispute to building the timeline of events and preparing for witness questioning, and she wonders whether tools meant for litigators assume a big team.

Anthropic says the Litigation Legal plugin for Claude adapts to in-house, firm associate, or solo practice, so her setting is one it is designed for. The plugin covers matter intake, portfolio tracking, legal holds, demand letters, subpoena triage, chronologies, depo prep (deposition preparation), privilege logs, claim charts, and brief drafting. A plugin bundles skills, subagents, and connectors into one installable package for a practice area. This one can run in Claude Cowork and the Microsoft 365 add-ins for desktop use, with the lawyer reviewing and approving outputs before anything moves downstream.